**Running plant skills from a folder of CSVs**

A plant with no live system connections can still use eleven of the twelve skills in Claude for Manufacturing, whose README calls scheduled exports "the designed path, not a fallback." A folder of CSV files runs them. The skills cover jobs such as make-to-order quotes, nonconformance and 8D write-ups, breakdown diagnosis and the morning numbers. The plugin lives in the GitHub repository `anthropics/claude-plugins-official`, and its README warns that it is a reference implementation supplied as is with no warranty: nobody actively maintains or monitors it, and contributions are not accepted.